**Spelling and argument shapes: Ruby idioms in the Claude Managed Agents SDK**

Developers who know Ruby well can still mistype Managed Agents calls, because a few names and shapes are particular to the Anthropic Ruby SDK.

*Two names end in an underscore.* The system prompt keyword is `system_:` and the method that posts events to a session is `send_`. The underscores avoid shadowing `Kernel#system` and `Kernel#send`.

*The model is written as a Symbol.* Creating an agent, the reusable and versioned object that sessions later reference through `agent.id` and `agent.version`, takes `name:`, `model:`, `system_:` and `tools:`. A model value looks like `:"claude-opus-5-6"`.

*The agent ID leads, without a keyword.* Four lifecycle calls live under `client.beta.agents`: `create` makes an agent, `update` changes it, `versions.list` enumerates its versions and `archive` archives it. The last three take the ID as their first positional argument. An update also passes `version:` beside the field being changed:

```ruby
updated_agent = client.beta.agents.update(
  agent.id,
  version: agent.version,
  system_: "You are a helpful coding agent. Always write tests."
)
puts "New version: #{updated_agent.version}"
```

The `version` on the returned object is the new one, not the one that was passed in.

*A message nests two arrays.* User input is delivered to a session as a `user.message` event. Even one line of text travels inside an `events:` array, and its `content` is an array of blocks:

```ruby
client.beta.sessions.events.send_(
  session.id,
  events: [{
    type: "user.message",
    content: [{type: "text", text: "Review the auth module"}]
  }]
)
```

The session's event stream should already be open when this call is made.